A graduate student wants to try web lookups in Claude for a seminar paper, and she wonders how far she can get before creating yet another account.

With Parallel Search, a plugin in the Claude marketplace, the listing splits features into two groups. Search, Fetch, Decisions and fast image search work without a Parallel account, subject to usage limits. Research, advanced image search and monitoring require sign-in.

She can therefore start with searching and fetching pages while staying within those limits. A research report, the advanced form of image search or ongoing monitoring would mean signing in first. One more caveat applies to everything: "Tool availability varies by account and client." What she sees in her setup may differ from what a classmate sees.